Fine-grained tool streaming, which forwards tool input from Claude with no server-side buffering or JSON validation, can be used through the Messages API on these seven platforms:

- Claude API
- Microsoft Foundry
- Claude Platform on AWS
- Amazon Bedrock
- Amazon Bedrock (bedrock-runtime)
- Claude Models on Google Cloud (Anthropic managed)
- Claude Models on Google Cloud (Google managed)

Amazon Bedrock and Amazon Bedrock (bedrock-runtime) count as separate entries, as do the two Google Cloud variants.